**Developers get 413 from our Claude apps gateway when they send big images. Which setting controls that?**

That's `limits.max_request_bytes` in `gateway.yaml`. It caps the inbound request body at 32 MiB by default, and the gateway answers an oversize request with `413` before it buffers the body. Raise the value if your developers send large files or images. This example sets 64 MiB:

```yaml
limits:
  max_request_bytes: 67108864
```

The gateway reads its config file once at startup, so restart it after the edit.

A neighboring key, `limits.max_url_length`, covers URLs rather than bodies. It has no value by default. Once you set it, a URL that is too long gets a `414` response.